The Google Cloud BigQuery listing in the Claude marketplace says that users of the connector can "move past standard analytics" by using BigQuery's advanced features. Forecasting is the one example of such a feature that the listing names. According to the listing, the point of using these features is to generate "higher-value intelligence."